# Questions and answers: taking the Linear × Claude Managed Agents bridge to production

These answers follow `skill.md`, the setup guide for the `managed-agents/linear` quickstart in anthropics/claude-quickstarts. The bridge is the server that passes Linear @mentions to a Claude Managed Agent and posts replies back.

**What replaces ngrok?**
A real deploy, such as Cloudflare Workers or Fly. The guide adds about this swap: "Nothing else changes."

**What needs shared storage when several instances run?**
The guide names two in-memory structures: the `seenEventIds` Set and the pending OAuth `state` map. It recommends Redis or a DB for both in multi-instance deploys.

**Can `.linear-tokens.json` stay?**
The guide advises against it. Owner-only permissions (`0600`) and atomic replacement suit a laptop but fall short for a server, so a real secret store should take over.

**Which Anthropic events should the endpoint receive?**
Exactly the ones the bridge handles. The quickstart registers `<url>/managed-agents/webhook`, where `<url>` is the bridge's public address, in Claude Console under Manage → Webhooks for `session.status_idled` and `session.status_terminated`.

**Where does the signing secret go, and does the workspace matter?**
The `whsec_…` secret from Console becomes `ANTHROPIC_WEBHOOK_SIGNING_KEY`. The endpoint has to live in the same workspace as the Anthropic credentials the bridge uses.

**Which header carries the signature?**
The guide reports a mismatch. The docs name `X-Webhook-Signature`, but what arrives on the wire follows the Standard Webhooks spec:

```
Webhook-Signature
Webhook-Id
Webhook-Timestamp
```

**Does that mismatch require a code change?**
Not when the SDK's `webhooks.unwrap()` does the verification, because it handles the difference. It matters only to someone verifying signatures by hand, who has to read the three headers listed above.